**Long-lived or temporary credentials for an AWS SigV4 connector**

An **AWS SigV4** custom connector, which lets Claude Tag call AWS service APIs, should use long-lived credentials from a dedicated IAM user where possible. Temporary credentials from AWS STS are accepted too, but they expire on their own schedule, and the connector stops working when that happens. Rotating them means re-entering all three values: the access key ID, the secret access key, and the session token.